In her first week on a large monorepo, Priya keeps a second terminal open only to copy long file paths into Claude Code. She also has a sticky note listing the three commands she remembers, and suspects there are more.

Claude Code has a shortcut for each problem. Typing `@` and then pressing Tab autocompletes file paths, so she can point Claude at a file without copying its location from another window. Typing `/` and pausing shows the full list of commands, so nothing needs memorizing.

Priya closes the spare terminal. When a request involves a deeply nested config file, she types `@` and uses Tab to complete the path. When she forgets a command name, she types `/`, waits a moment and reads the list.